An event-planning assistant has outgrown its first design. Conversations about a wedding run for weeks, vendor integrations number in the hundreds, and the developer calls a second model by hand for tricky schedules. Three Messages API (`/v1/messages`) features match these problems.

Threshold compaction (`context_management`) works server-side, and its results are returned and round-tripped statelessly through the API response. The tool search tool (`tool_search`), run by Anthropic, searches the request's tool definitions in memory on each call and stores nothing after the response. The advisor tool (`advisor`) returns the advisor model's output in the response, with nothing stored server-side afterward.

In the Messages API, all three are eligible for zero data retention (ZDR), both Legacy ZDR and the beta Enterprise Frontier Safeguards (EFS) ZDR. None of them is eligible for HIPAA readiness, which is judged separately from ZDR.